**`exclude_tools`: never cleared, still in context**

`exclude_tools` shields the named tools from tool result clearing, a strategy of context editing (beta) on the Claude API. It is the remedy when Claude loses something that it needs from a tool's results. This edit, for the `edits` array of `context_management`, protects a tool named `web_search`:

```json
{
  "type": "clear_tool_uses_20250919",
  "exclude_tools": ["web_search"]
}
```

The protected results are never cleared, and they go on occupying context. Java and PHP spell the option `excludeTools`, while C# and Go spell it `ExcludeTools`.